Wording differs among the 404s for tool-generated files and artifacts in Anthropic's Compliance API, but all of them share one fix. A content request for a generated file can fail with `File content not found` or `Generated file content not found`, while a metadata request fails with `Generated file not found`. Both kinds of generated-file request can also report `Chat conversation not found` or `File not found`. For artifacts, either endpoint uses a single message, `Artifact version not found`.